A bakery chain's ordering agent refuses a new job because a folder it wants is already there, and the developer is tempted to delete the folder at once. The log reads `something already exists at the memory store's path`.

Check before deleting. For a self-hosted worker in Claude Managed Agents (beta), this message has two causes: another session on the same filesystem is using the path, or an earlier session's worker was killed before teardown and left the directory behind.

If some worker is still running a session that uses the path, leave the directory alone, because that worker removes it when it finishes with the session. If none is, remove the directory named in the log line; edits inside it that had not synced are lost. Running two such sessions at once requires isolating sessions that share a store.